To save setup code, Noor defined one settings object at the top of her fitness-coaching server and passed it into every member's chat. A handler adjusted a field for one member, and the edit turned up in another member's later request.

Message threads (beta) in the Anthropic TypeScript SDK keep a conversation on the server, and they do not copy the objects passed to them. An edit to such an object can reach later requests, including automatic resumes of a turn that stopped early. Each user should therefore get their own thread and their own objects. Noor builds everything fresh inside a function that she calls once per member:

```ts
function createThreadFor(name: string) {
  return client.beta.messages.thread({
    model: 'claude-sonnet-5-6',
    max_tokens: 1024,
    system: `You are a fitness coach for ${name}.`,
  });
}
```